A Claude Opus 5 request that runs at effort `xhigh` or `max` cannot also turn thinking off, and the Claude API rejects the combination with a 400. Effort is the cost-quality parameter, written as `Effort` under `OutputConfig` in Go. Bringing it down to `high` or below makes the disabled setting valid on Claude Opus 5. In the Anthropic Go SDK, the setting subject to this limit is `anthropic.ThinkingConfigParamUnion{OfDisabled: &anthropic.ThinkingConfigDisabledParam{}}`.